**A cost spike after changing course mid-session**

A manuscript-editing tool on Claude Opus 5.5 loads about 100,000 tokens of a novel. When an author starts replying slowly, the code switches to longer-lived storage of that text, and one turn suddenly costs far more than its neighbours.

The cause is a change of prompt cache duration. Claude's cache keeps a request's repeated prefix for 5 minutes by default or for 1 hour. Anthropic tested a conversation cached at 5 minutes: the first turn added at the 1-hour duration wrote the full prompt again, one time. At 100,000 tokens on Claude Opus 5.5, that was $0.80 USD, against $0.02 USD of input for a turn that read the cache.

The fix is to pick the duration when the conversation starts. The developer can count gaps between requests in past editing sessions and set the duration from the first request.